**Q: Who is the protocol-writing skill in anthropics/healthcare meant for?**

The Clinical Trial Protocol skill names three groups of target users: clinical researchers, regulatory affairs professionals and protocol writers. It is a Claude Code skill in the Claude for Healthcare plugin, whose skill table lists its audience as pharma, and it generates preliminary clinical trial protocols for medical devices or drugs. Being one of those target users does not remove the need for outside review. The skill's README calls consultation with clinical trial experts, biostatisticians and regulatory affairs specialists essential, and it says generated protocols are not medical, legal or regulatory advice.